Kwame's IT department ships Claude Code through its own software catalog, one tested version at a time. Developers keep ending up on other versions, and his workaround is a wiki page asking everyone to set a variable in their shell profile.

A Claude apps gateway managed policy can set it for them. The `env` block inside a policy's `code` or `cli` settings in `gateway.yaml` merges environment variables into the Claude Code CLI process. It suits telemetry, auto-update, and model-name overrides.

Two variables concern updates. `DISABLE_AUTOUPDATER` stops background updates. `DISABLE_UPDATES` blocks background and manual updates alike, which is what pinning versions through your own distribution calls for, so Kwame picks it:

```yaml
managed:
  policies:
    - match: {}
      cli:
        env:
          DISABLE_UPDATES: "1"
```

The CLI enforces `env`. Some variables, such as proxy and base-URL ones, need each developer's approval in a security dialog first.